A procurement analyst at a shipping company must write one paragraph explaining what a proposed tool brings to the firm's effort to update its aging software. His manager has asked whether it does anything beyond writing new code.

For Claude Code, Anthropic's code modernization page gives a three-part answer. According to Anthropic, Claude Code combines AI code generation with deep codebase understanding and enterprise-grade security, and this combination is meant to transform how organizations approach code modernization, the work of bringing legacy software up to date. The analyst can therefore list three ingredients: producing code, understanding the existing codebase in depth, and security at the level enterprises expect. So his answer to the manager is that generation is one component of three in Anthropic's description. He should attribute the wording to Anthropic, since it is the company's own account of its product.